**We made a batch of user profiles with only a name and `reference_id`, then remembered that Anthropic limited our organization to billing customers. Do we have to recreate them for Linked billing?**

Recreating them isn't needed. Update `access_type` on each existing profile instead.

The rule in Linked billing (beta on Claude Platform) is this: when Anthropic has limited your organization to billing customers, a user profile, the record that stands for one of your customers, needs `"access_type": "passthrough"`. You can't bill a profile that lacks it. A create request carrying just a name and `reference_id` omits the field, so fix your creation code too, and send `"access_type": "passthrough"` with every new profile from now on. This requirement is tied to that limit on your organization.